**Q: "You" or "we" in a Claude Cookbook notebook? And how formal should it sound?**

Either pronoun works. The voice and tone guidelines in the cookbook-audit skill, the notebook-review instructions in the anthropics/claude-cookbooks repository, allow second person ("you") or first person plural ("we"), on the condition that you stay consistent within a notebook. A notebook that switches between them partway through doesn't meet that condition. For tone, the skill asks Anthropic Cookbooks to be professional but approachable. It also wants them to be educational and agency-building, a term the skill uses for helping users understand why approaches work and not just how. Finally, the writing should be respectful of the user's intelligence and time.